**Q: My professor is new and I have no old exams from her. A friend has just two from a different professor. Will Anthropic's exam-forecast skill tell either of us what the questions will be?**

It won't predict specific questions for anyone. The exam-forecast skill, in the law-student plugin of the claude-for-legal repository, explains that past exams show patterns, not tomorrow's prompt. In your case, with no prior exams from the professor, it cannot forecast at all and falls back to listing what the syllabus covers so you can study that. Your friend's case is also weak: the skill says it does not work reliably with only 1-2 past exams, and it flags that as a thin sample.